Should a Claude API request fail, or carry on without the affected reasoning, when its replayed `thinking` blocks no longer match the history before them? On models with preserved thinking, a developer picks between those outcomes with `"error"` or `"drop_block"`. The choice goes under `thinking.block_binding`, with the `thinking-binding-controls-2026-08-01` beta header, in a field whose name must be written precisely as `prefix_mismatch_behavior`.

```json
"block_binding": {"prefix_mismatch_behavior": "drop_block"}
```